**`terraform state rm` for a tainted grant missing from Google Cloud**

`terraform state rm`, run with a grant's address and followed by another apply, is the fix when a Terraform plan says that a grant "is tainted, so must be replaced." and the grant isn't present in Google Cloud. If the grant is present there, use `terraform untaint` with the address instead. Neither case permits applying the plan that showed the message. This applies to the Terraform file that sets up a customer-owned Cloud Storage bucket for Enterprise Frontier Safeguards, which is in beta.